Admins can assign a developer's billing group from the Claude apps gateway itself when they log spend by group, a feature that needs Claude Code v2.1.327 or later on gateway replicas and developer machines. Before adding a policy for that purpose, note that it can take the place of the policy the developer currently receives, or of their endpoint-managed settings. The method is to serve, in a gateway policy, the Claude Code key `attributionProject`.